Dmitri's parser fails on its first run. He is a backend developer at a recipe app, and he assumed that asking for an agent's revision history would return a bare JSON list. The agent is a Claude Managed Agents agent on Amazon Bedrock.

The beta List Agent Versions endpoint for Amazon Bedrock (`GET /anthropic/v1/agents/{agent_id}/versions`) returns an object. The agent versions sit in its `data` field, an array of `BetaManagedAgentsBedrockAgentListItem` objects, beside the `next_page` pagination cursor. Shortened to a few item fields, a 200 response looks like this:

```json
{
  "data": [
    {
      "id": "agent_011CZkYpogX7uDKUyvBTophP",
      "type": "agent",
      "version": 1
    }
  ],
  "next_page": "page_N"
}
```

Dmitri changes his code to iterate over `data` and to treat each element as one version of the agent.